**I'm writing my own verifier for the Access Transparency transparency log. Which tree and proof algorithms should I implement?**

Implement the ones in RFC 9162 (https://www.rfc-editor.org/rfc/rfc9162). That RFC defines the Merkle tree, inclusion proof and consistency proof algorithms used by Anthropic's Access Transparency transparency log, a beta feature read through the Compliance API.

The two proofs answer different questions. An inclusion proof shows that an event's leaf is committed in the tree, by reproducing the root hash in a signed checkpoint. A consistency proof shows that a newer checkpoint's log still extends one you kept earlier. You can call the proof endpoints, which are a convenience, or compute both proofs yourself from the hash tiles, which are the primary interface.